`resp.Usage` on a response from `client.Messages.New` holds the token counts that show prompt caching activity in the Claude Go SDK. Two of its fields matter for verification: `CacheCreationInputTokens`, for input tokens involved in creating a cache, and `CacheReadInputTokens`, for input tokens read from one. Printing both after each Claude API call shows whether cache hits are occurring.

```go
resp, err := client.Messages.New(context.Background(), params)
if err != nil {
    log.Fatal(err)
}
fmt.Println("created:", resp.Usage.CacheCreationInputTokens)
fmt.Println("read:", resp.Usage.CacheReadInputTokens)
```